A developer leaves an improvement loop running overnight on a Claude-powered travel itinerary planner. In the morning the loop is paused: its latest edit reached into one of the files listed as part of the eval harness, the machinery that runs the eval.

This pause is intended behavior in the `/claude-api hillclimb` workflow, which repeatedly changes an app and reruns a fixed eval. The loop's state file holds a list of paths at `_state.json.harness_paths`. If a round's patch touches any path on that list, the next run stops for `--approve-harness`.

Such a round cannot run unattended. The right step is to show the developer the diff and wait for an OK before the eval continues. For the itinerary planner, that means reading the overnight patch and approving it before a score is produced for that round.